**Two lists that must agree before a session starts**

Under `limited` networking in Claude Managed Agents, the environment has a host list and each web tool can have a domain list. Since October 7, 2026, a mismatch has surfaced as a 400 error, whether at session creation or on a session update that introduces the stray entry. Widening the environment's `allowed_hosts` to cover the host resolves it, and so does trimming the tool's list. The rule behind the error is that every entry in an enabled web tool's `allowed_domains` must fall within `allowed_hosts`.